**Briefing: the October 21, 2026 release of Claude Security**

*What happened.* On October 21, 2026, Anthropic announced a new version of Claude Security, its product for finding vulnerabilities in code repositories. The release became available that same day in public beta for Claude Enterprise customers.

*What changed.* Anthropic summarized the release in four points:

- Claude Security keeps up with repositories as code changes, instead of waiting for someone to start a scan.
- It tracks findings, meaning the issues it reports, until they are fixed.
- It learns from the context that a team adds about its environment.
- It connects to other tools through an API and through MCP.

*Adoption to that date.* According to Anthropic's announcement, thousands of organizations had used Claude Security since it entered public beta in April, and they had found over a million vulnerabilities with it.

*Models behind it.* Anthropic stated that Claude Security is powered by its full family of models, including Claude Mythos. An organization does not need Cyber Verification Program access to use it.

*Credit offer.* Alongside the release, Anthropic offered organizations $25,000 in free usage credits each month, for two months. The offer applies to usage through December 31, 2026, and the full terms are in the Help Center.